Every month a fund administrator pulls the same kind of ledger export, and she worries that a check for this month's file could turn up last month's instead.

The tres-report-create skill for TRES Finance, which Claude Code uses to generate reports, guards against this by advising a unique `exportName` for each run, for example by appending the date or a timestamp. The skill confirms that a report was created, and later polls it, by querying `report` with the exact name it triggered with:

```json
{ "name": "<the exact exportName from Step 1>", "ordering": "-created_at", "limit": 1 }
```

Step 1 here is the export trigger. A malformed trigger can return HTTP 200 and create nothing. If the name were reused, the lookup could match an older report with that name. A unique name ensures the match is the new row.